Claude Enterprise spend limits form a three-level hierarchy set by the Primary Owner or an Owner. The Organization limit is the maximum monthly spend across all seats and usage. Group limits apply to RBAC (role-based access control) groups and are set under the "By group" tab. Individual limits apply to one team member and are set in the Spending defaults section under the "By member" tab. Limits cascade, and a user can never exceed the organization limits. Claude Console offers organization and workspace limits, plus per-developer limits in Claude Code workspaces.